**Q: We have one "bad request" bucket in our error handling. Does the Claude API use a single code for everything wrong with what I sent?**

It uses two, and they call for different repairs. A 400 `invalid_request_error` says the request's format or parameters are invalid, for example malformed JSON or a missing required parameter. A 413 `request_too_large` says the request exceeds size limits.

With a 400 you correct what the request contains, and with a 413 you make the request smaller. Sharing one bucket is fine for the retry decision, since neither error is retryable and resending the same payload won't help. For the message you log or show to a developer, keep them apart so that an oversized request isn't debugged as a syntax mistake.